**Q: I just joined a new team and I'm drowning in Slack. There are months of channel history, huge threads and three meetings this week I don't feel ready for. Someone said to try Claude Tag. Would it help with any of this?**

It fits all three problems. Claude Tag, which is Claude inside Slack, can review channel history to help you understand ongoing projects. It summarizes long threads, breaks down complex discussions and drafts responses without you leaving Slack. Before a meeting, have it pull together the relevant conversations and shared documents from your workspace. When an unfamiliar topic comes up mid-conversation, you can also ask it for a quick answer about industry trends, technical concepts or company information.